# Administrator checklist for Claude Code 2.1.265 and 2.1.267

Use this list if your organization runs a Claude apps gateway (the sign-in and managed settings service for Claude Code clients), a self-hosted runner, or Claude Tag (Claude in Slack).

- [ ] **Decide where telemetry should go.** Release 2.1.265 (September 8, 2026) made gateway sessions send OpenTelemetry directly to a collector when the gateway's managed settings name one in `OTEL_EXPORTER_OTLP_ENDPOINT`. Without a named collector, the data continued to travel through the gateway's relay.
- [ ] **Expect two more fields from desktop products.** In the same release, telemetry from Claude Desktop and Cowork sent through a gateway gained `user.email` and `user.groups`, bringing it in line with terminal sessions.
- [ ] **Tell developers about 429 responses.** With 2.1.267 (September 9, 2026), a gateway upstream configured with `forward_user_identity` passed a 429 unchanged to any developer whose email had been forwarded. Failover to the next upstream ended for that case so that per-user limits at the proxy would hold.
- [ ] **Watch runner output for git proxy warnings.** In 2.1.267 the self-hosted runner started reporting `--use-anthropic-git-proxy` to the server at registration. Each session still cloning through the legacy git proxy produced a warning.
- [ ] **Use the shortcut in Claude Tag connection forms.** The 2.1.267 notes recorded a new "Use a custom connector" link on the preset connection forms in Claude Tag admin settings. An admin partway through a preset form can follow it to switch to a custom connection without starting over.